**How the examples pattern works in Skill authoring**

In Agent Skills on Claude Platform, the examples pattern means including input/output pairs in the Skill's instructions, exactly as one would in regular prompting. Each pair shows a sample input next to the output wanted for it. The pattern is intended for Skills whose output quality depends on seeing examples, such as one that generates commit messages. Its advantage over description alone is clarity: samples communicate the desired style and the desired level of detail to Claude more clearly than a written explanation by itself.